**Doesn't running a dream in the Claude API overwrite my existing memory store? That's why I've been avoiding it.**

By default it does not. A dream, the asynchronous job that reads a memory store and past sessions and produces a reorganized version, writes its result to a new memory store and doesn't change the input memory store. Writing into the original happens when `output_behavior` is set to `update_existing`; the dream then puts its result into the input memory store instead of a new one. Leave the default in place if you want the original store untouched, and choose `update_existing` if you want the reorganized content in the same store. The Dreams API is in research preview, so these shapes may change.